**Reading Versus Adding: Two Kinds of Tools in the Kajabi Connector for Claude**

The Kajabi connector gives Claude tools, meaning named actions, for working with a creator business on Kajabi. One way to sort them is by whether they read existing information or add something new.

| | Read tools | Tools that create or add |
|---|---|---|
| Naming | `search_`, `list_`, `get_` | `create_`, `add_` |
| Examples | `search_contacts`, `list_orders`, `get_site_summary` | `create_course`, `create_offer`, `create_segment`, `add_account_user` |

The three read tools are there, in the words of the connector's Claude marketplace listing, to "help you analyze your audience and revenue without leaving Claude." Their names point to contacts, orders and a summary of the site.

The creating side is larger. Five of its tools concern products and offers: `create_course`, `create_coaching`, `create_coaching_session`, `create_download` and `create_offer`. Coaching appears twice in that group, since `create_coaching` and `create_coaching_session` are separate tools.

Another five tools deal with neither products nor pages. Four begin with `create_`: `create_segment`, `create_tag`, `create_automation` and `create_event`. The fifth, `add_account_user`, uses the `add_` prefix instead.

For a question such as what has been ordered, the name that fits is a read tool, `list_orders`. For a request to set up a download or a tag, the matching names are `create_download` and `create_tag`.